**`/resume` on a running background session**

From Claude Code v2.1.285, `/resume` used on a background session that is still running moves your current conversation to the background and attaches the terminal to the running session. It prints `Opening "<title>", running in the background (<id>)`. Pressing `←` on an empty prompt returns to agent view, which also lists the conversation you left. When the current conversation can't move to the background, for example because you're already attached to a background session or session persistence is off, `/resume` prints how to open or stop the running session instead.